**Ordering instructions, samples and the new message**

When you assemble a prompt for Claude Platform from three pieces (your instructions, some sample message-and-reply pairs, and the message Claude has to answer), a good order puts the instructions first and the new message last. A coffee company's prompt for review replies does this: the style description leads, and the review awaiting a reply closes the prompt. The middle position, after the instructions and before the new message, is a good place for the examples.